**AI as a Thinking Partner in Career Planning**

"AI in career planning" is a lesson in Claude Academy's AI Fluency for Students course. Its central idea is that a student should treat an AI such as Claude as a thinking partner. The lesson rejects two other roles for the AI: a machine that makes career decisions for the student, and a machine that turns out generic content for them.

The lesson divides career planning into three areas and assigns the work differently in each.

- **Career mapping.** The AI supplies information, and the student supplies self-knowledge and values.
- **Skill building.** The AI serves as a coach while the student develops specific capabilities.
- **Job searching.** The AI helps with research and practice, and the student stays authentic in how they present themselves.

Four learning goals follow from this division. A student who finishes the lesson should be able to use AI thoughtfully for career exploration, skill building, job searching and job application support. They should be able to create authentic application materials with AI support while keeping their unique voice. Interview practice with AI in the role of coach is the third goal, and the fourth is a strategic approach to career development that uses AI appropriately.

The lesson also treats its own subject as something with career value. AI Fluency, the skill the course is named for, is described as becoming a valuable career skill in its own right. Students are encouraged both to develop it and to showcase it, so a student who learns to plan a career with AI also gains a skill worth highlighting.